Priya builds iPhone apps for a tutoring company and has been asked to add live video lessons. Her screens already exist, and she wants to know how they should connect to Zoom's video library before she writes any session code.

The partner-built Zoom plugin for Claude, in the GitHub repository anthropics/knowledge-work-plugins, covers this in its video-sdk skill, on the iOS architecture concept page at `partner-built/zoom-plugin/skills/video-sdk/ios/concepts/architecture.md`. In the layout described there, the user interface, written in SwiftUI or UIKit, talks to a middle layer called the Session Store / Coordinator. That store calls the Zoom Video SDK for iOS.

For Priya, a lesson screen sends its request to the store, and the store makes the SDK call. The same page recommends this layer as the way to isolate SDK-specific logic, and the arrangement is the same for SwiftUI and UIKit.